Abstract tools are the key principle for building effective agents on the Claude API. An agent gives Claude a goal and a set of tools and lets it decide how to combine them, and those tools should be reasonably abstract rather than hyper-specialized. Claude Code is the standard illustration: it offers general tools such as `bash` for running any command, and it has no dedicated "refactor code" tool.